An inline image is enough to stop Claude for Outlook from forwarding an email once the organization blocks even a single Microsoft Purview label, because forwarding is unavailable for email with an attachment of any kind. Reading attachments is limited as well: a PDF or current-format Office file stays unread if its label is blocked or cannot be read by Claude. Both behaviors result from sensitivity label blocking, a feature of Enterprise plans.